**My file host just flipped to Approved in the Claude developer portal. Can I use it this second? Also, what do the other statuses mean?**

Allow five minutes after approval before using a new host for your connector's file transfers.

Under **File hosts** at claude.ai/directory/manage, a submitted host reads **In review** until a reviewer decides, then changes to **Approved** or **Not approved**. If you see **Needs your reply** or **Not approved**, click the status itself: that lets you answer the reviewer or read the reason.

Removal goes through review as well. Click the trash can button on the host's row, and a reviewer approves the removal.